Whether anyone attested to a security control cannot be settled from an empty value in the Compliance API's Security posture results on Claude Platform. Controls with the status `not_evaluated`, `not_applicable` or `descriptive` always show `null`, and other cases do too. A populated object does not guarantee that the attestation is in effect either, as in this excerpt of a control's `attestation` field:

```json
"attestation": {
  "state": "review_due",
  "attested_at": "2026-11-02T09:30:00.008771Z"
}
```